Before wiring a newspaper's finance system to Claude Enterprise, a developer wants a quick check in a terminal: which reporting categories has the organization's owner set up for claude.ai projects, and what are their IDs?

Those categories are tag keys, part of project tags (beta). The Python SDK lists the organization's active tag keys, newest first:

```python
client = anthropic.Anthropic()

for tag_key in client.beta.organization.apps.project_tag_keys.list():
    print(f"{tag_key.key}: {tag_key.id}")
```

The client reads its credential from the `ANTHROPIC_API_KEY` environment variable, which here holds an Enterprise Admin API key with the `read:project_tags` scope. The SDK should be the latest version, and it sends the `ce-project-tags-2026-10-09` beta header itself. A tag key named `cost_code` prints as a line like `cost_code: tkey_011CApj74oBi3YEPAowfXi4W`.